**The server certificate check failed for our Claude Enterprise MCP tunnel. Can I load the cert anyway and debug after deploying?**

Stop there. With **Your own server certificate**, you create and check the certificates before you deploy, and you continue only if the server certificate check passes. Once it does, give the certificate to the proxy. Replace the `certificates` block in the Helm chart's `values.yaml`:

```yaml
certificates:
  serverCertSecret: tunnel-tls
```

Then create that Secret from the directory that holds the certificate and its key:

```bash
kubectl -n mcp-tunnel create secret generic tunnel-tls \
  --from-file=tls.crt --from-file=tls.key
```

Use your install's name as the namespace if it isn't `mcp-tunnel`. This option runs no setup component and no renewal job, so renew the certificate before it expires.